Priya builds a tutoring tool for logic puzzles. Students stare at a blank screen until Claude has finished, and she wants both the reasoning and the answer to appear as they are produced.

Streaming with extended thinking on the Claude API fits this. Extended thinking makes Claude reason in thinking blocks before it answers. With the Anthropic Python SDK and Claude Sonnet 5.5, she opens the stream in a `with` statement, loops over the events and branches on `event.type`:

```python
import anthropic

client = anthropic.Anthropic()

with client.messages.stream(
    model="claude-sonnet-5-5",
    max_tokens=16000,
    thinking={"type": "adaptive", "display": "summarized"},
    output_config={"effort": "xhigh"},
    messages=[{"role": "user", "content": "List every valid ordering of the five talks."}],
) as stream:
    for event in stream:
        print(event.type)
```

The Claude Cookbook's example handles four event types: `content_block_start`, `content_block_delta`, `content_block_stop` and `message_stop`. Priya keeps `"display": "summarized"` because Claude Sonnet 5.5 defaults to `"omitted"`, which returns thinking blocks with empty text.